# Design note: a project inventory built on the Compliance API

**Goal.** Keep a table of a Claude Enterprise organization's claude.ai projects and their attachments, refreshed from the Compliance API with a Compliance Access Key scoped to `read:compliance_user_data`.

**One table for projects.** There are two project models. Classic projects bundle chats. In the new projects experience, each project is one continuing conversation where Claude coordinates related work, starting a thread per task. The API's project endpoints deliver both in a single list with identical fields, so one schema serves both, with `is_coordinated` (`true` for the new experience) stored as a column.

**Label the count by kind.** New-experience projects hold remote sessions, not chats, and `chats_count` reports the number of those sessions, up to 5,000. The inventory displays that figure as sessions for those rows and treats 5,000 as the ceiling of the count.

**Attachment columns.** List project attachments returns an object with `data`, `has_more` and `next_page`. A sample file entry from `data` looks like this:

```json
{
  "id": "claude_file_01UaT9wBcDfGhJkLmNpQrSv7",
  "created_at": "2026-04-10T08:09:10Z",
  "filename": "dashboard_mockup_v1.pdf",
  "mime_type": "application/pdf",
  "size_bytes": 482133,
  "md5": "56367e4d2705cc9c025ad07424e944f0",
  "type": "project_file"
}
```

The sample `project_doc` entry, a plain-text document, has the same fields minus `size_bytes` and `md5`. Those two columns are therefore optional.

**File IDs are short-lived in new-experience projects.** Saving a file replaces its ID, and requests for the replaced ID get a 404 even though the file can still exist. The inventory doesn't mark a file as removed after such a 404. It calls List project attachments again and stores the ID found there.